**Catching problems that tests and typechecks miss in Claude Code**

Passing tests and a clean typecheck still let some problems through. After Claude reports that a task is finished, an extra step in Claude Code targets those leftovers by making Claude actually build and launch the app and then inspect what comes out. To trigger that step, enter `/verify` in the session.